While testing a pre-call page, a QA engineer wonders what happens on a machine where the device list has no camera, no microphone or no speaker entry.

In the Diagnostic Page Pattern example for the Zoom Probe SDK, part of the partner-built Zoom plugin in Anthropic's knowledge-work-plugins repository, each ID comes from the first entry in `devices.devices` with a matching `kind`: `"videoinput"` for the camera, `"audioinput"` for the microphone and `"audiooutput"` for the speaker. Here `devices` is the result of `prober.requestMediaDevices()`.

```javascript
const cameraId = devices.devices?.find((d) => d.kind === "videoinput")?.deviceId || "default";
const micId = devices.devices?.find((d) => d.kind === "audioinput")?.deviceId || "default";
const speakerId = devices.devices?.find((d) => d.kind === "audiooutput")?.deviceId;
```

The camera and microphone fall back to `"default"` when nothing matches. The speaker line has no such fallback.